PR Steward in Claude Code considers who started a failed check's run when a listed bot's pull request is in a public github.com repository. It doesn't start by itself if someone without write access may have started the run, or if it couldn't read where the run came from. Examples are a workflow that runs on the `pull_request_target` or `workflow_run` event, and a run started by `github-actions[bot]`. Comment `@claude steward` to start it.